**I can't find an `attach` method on `external_keys`**

*I registered a customer-managed encryption key with Anthropic's Admin API in Python and expected something on the key resource that hooks it up to a workspace. What am I missing?*

The attachment is made from the workspace side, as an ordinary workspace update that carries `external_key_id`. Before that comes one more step: validate the key. With `key` being the object returned when you registered it:

```python
client.beta.organization.external_keys.validate(key.id)
client.beta.organization.workspaces.update("wrkspc_...", external_key_id=key.id)
```

Keep that order: register, validate, and only then attach. Claude Platform on AWS is the exception. It has no validate step and uses a different client, so these two lines aren't the recipe there.